**I heard that the biggest payoff from a Claude Cowork pilot comes from the work only our top people can do well. Is that right?**

Yes, according to Anthropic's guide "Deploying Claude across your organization." Among its pilot categories, the guide says expertise-dependent but process-driven work pays back the most. Its examples are business reviews, specialized recruiting screens and product briefs. Only an organization's best people do this work well today, because they have internalized a process that nobody ever wrote down. The return comes from capturing that process: once it is encoded in a Claude Cowork skill, everyone on the team inherits it.